At 7 am each day, a revenue and metrics digest reaches Anthropic leadership's Slack, and analysts in finance and strategy create interactive forecasting and cohort dashboards from a prompt without SQL or help from engineering. Alice Fong offered both in May 2026 as examples of how Anthropic's CFO organization uses Claude Cowork. She wrote that her colleagues rely on many of the skills now packaged into Claude Cowork plugins for financial services.